**Downloading Zoom Recordings: curl, Node.js and Python Compared**

A Zoom recording download URL may answer with an HTTP 301 or 302 redirect rather than the file. The API Architecture guide of the Zoom plugin (partner-built, in anthropics/knowledge-work-plugins) therefore says always to follow redirects, and it shows how in three clients.

| Client | How redirects are followed | How the file is read |
|---|---|---|
| curl | the `-L` flag | not shown |
| Node.js `fetch` | `redirect: 'follow'` | `await response.arrayBuffer()` |
| Python `requests.get` | `allow_redirects=True` | `response.iter_content(chunk_size=8192)` with `stream=True` |

Both `fetch` and `requests` follow redirects by default. The guide's samples still write the option out. Its curl commands include `-L`.

In Node.js, the response body ends up in a buffer:

```javascript
const response = await fetch(downloadUrl, {
  headers: { 'Authorization': `Bearer ${accessToken}` },
  redirect: 'follow'
});

const fileBuffer = await response.arrayBuffer();
```

Python takes a different route and streams the body into a file in chunks:

```python
response = requests.get(
    download_url,
    headers={'Authorization': f'Bearer {access_token}'},
    allow_redirects=True,
    stream=True
)

with open('recording.mp4', 'wb') as f:
    for chunk in response.iter_content(chunk_size=8192):
        f.write(chunk)
```

Neither of these short download samples includes error handling or retries, and a real integration needs both. The same guide states that Zoom may disable an app whose error-to-request ratio, meaning the share of its calls that fail, stays consistently high. It advises building robust error handling and graceful retry logic, and that advice applies whichever client is chosen.